**Q: Can I rely on sandbox egress rules to restrict web browsing in self-hosted Claude Managed Agents?**

Not for the built-in web tools. `web_search` and `web_fetch` run outside your sandboxes: the inference provider performs each search and each fetch, so a sandbox's network rules have no effect on them. To narrow what agents read, use controls built for the web tools. Server-wide, you can set either `web_tools.allowed_domains` or `web_tools.blocked_domains` (not both), and each agent has its own web search and web fetch restrictions. Note that domain lists don't limit search queries, which still go to the search service.